**`sources` in `anthropic_beta_claude_tag_slack_workspace`**

`sources` is a nested schema on the `anthropic_beta_claude_tag_slack_workspace` resource of the Anthropic Terraform provider, which is in public beta. The resource represents a Slack workspace that the organization has connected, either itself or through its Slack Enterprise Grid. The `sources` schema is divided into one entry per setting, and those entries include:

```text
sources.guest_policy
sources.instructions
sources.model
sources.reply_mode
```

The attributes listed under each of these entries are marked read-only.